**Glossary: Names and Nicknames from Brex's Use of Claude Code**

These terms come from how employees of the finance platform Brex described Claude Code, Anthropic's agentic coding solution, in an Anthropic article dated October 30, 2025.

**Brex Explorer.** This is a text-to-SQL interface that Sumeet Marwaha's Data & Analytics team built on Claude Code and MCP servers. Employees who are not SQL experts, such as a sales manager, pose a question in plain text, and the system translates the query, runs it and summarizes the results.

**"Everything tool."** Hércules Gimenes, Software Engineering Lead on the Product AI team, used this phrase for Claude Code. It refers to the tool's usefulness for integrating Brex's domain knowledge with external best practices.

**"Oracle."** The word describes Claude Code acting as an organizational knowledge repository that answers questions about codebase functionality. Understanding how different systems connect had always been challenging in Brex's complex monorepo, which uses Kotlin and Bazel. Anthropic's article ranked this role as perhaps the most significant unexpected benefit.

**`/submit-pr`.** Brex teams created custom Claude Code commands that load relevant context automatically, and this is one of them. It fetches git status, recent changes and related PR (pull request) information before it executes.

**"The world's best intern."** Senior Content Designer Andy Reed said working with Claude Code feels like having one. Among the tools he built with it was a Figma plugin that reviews designs against Brex's standards automatically.